**Is retrying a refused Claude request limited to the Claude API?**

*Question:* We reach Claude through a cloud provider, and I believed that retrying a refusal on a second model was either a beta feature or available only from Anthropic directly. True?

**Answer:** Neither is true. Detecting `stop_reason: "refusal"` in your code and resending the request to another model is rated stable on all of these platforms:

- Claude API
- Amazon Bedrock
- Amazon Bedrock (bedrock-runtime)
- Claude Platform on AWS
- Claude Models on Google Cloud (Anthropic managed)
- Claude Models on Google Cloud (Google managed)
- Microsoft Foundry

Both Google Cloud variants are covered, as is the bedrock-runtime route on Amazon Bedrock, so a team on any of these can write the retry itself.